Don't wait for an email from Anthropic if your key management service goes out of reach of a Claude Platform workspace, because nobody gets notified of that event. An email usually follows only the other failure, a revoked or disabled key. Making the service reachable again is what resolves the outage. Both cases concern the customer-managed key (CMEK), your own key that encrypts workspace data, which you can use through Enterprise Data Controls or the beta Enterprise Frontier Safeguards.